The Kolena connector for Claude, which turns repeated document review into a Kolena Agent, works with documents and runs through five tools:

```
kolena_create_upload_target
kolena_get_run
kolena_list_runs
kolena_list_run_results
kolena_download_run_documents
```

The first creates an upload target. The other four concern runs: getting a run, listing runs, listing run results and downloading run documents.